**Auto mode without classifier overhead charges**

No charge for classifier overhead was the billing effect of a default that Claude Code changed on September 19, 2026. People using auto mode through the Claude API, an Enterprise plan, Bedrock, Vertex, Foundry or a gateway were moved to it in version 2.1.278. One exception remained: when Claude Code dropped back to billed classification, it warned the user. The new default that carried no overhead charge was the server-side classifier.